**Q: On Windows, PowerShell tells me `The term '/plugin' is not recognized as the name of a cmdlet`. Do I need to install some extra tool to get Claude Code plugins working?**

No extra tool is involved. PowerShell rejects `/plugin` because it is a Claude Code command and not a program PowerShell can launch.

Either of two approaches works. You can run `claude` to start a session and then type `/plugin` at the Claude Code prompt. Or you can install from PowerShell itself, with no session:

```shell
claude plugin install <plugin>@<marketplace>
```

Here `<marketplace>` is the catalog the plugin comes from. Bash and Zsh users who make the same slip see their own shells' version of this error.